**`stream.isStartShareScreenWithVideoElement()` (Zoom Video SDK for Web)**

`stream.isStartShareScreenWithVideoElement()` tells an app which element type to hand to `stream.startShareScreen()` in the Zoom Video SDK for Web. If it returns true, the app passes a video element, cast as `video as unknown as HTMLCanvasElement`; otherwise it passes a canvas element. The Zoom plugin's video-sdk/web skill, in Anthropic's knowledge-work-plugins repository, runs this check before sharing starts.

```javascript
const stream = client.getMediaStream();

if (stream.isStartShareScreenWithVideoElement()) {
  const video = document.getElementById('share-video');
  await stream.startShareScreen(video as unknown as HTMLCanvasElement);
} else {
  const canvas = document.getElementById('share-canvas');
  await stream.startShareScreen(canvas);
}
```